**Q: I pressed `p` in the MCP Inspector TUI expecting Prompts and landed on Protocol. Aren't the shortcuts just first letters?**

Not always. The tab keys in the MCP Inspector's terminal interface were chosen to avoid collisions. Protocol owns `p`, so Prompts uses `m`. Console uses `o` because `c` is the global Connect action. Tasks takes `s`, its only free letter, which leaves Subscriptions with `u` and Skills with `k`.

| Tab | Key |
| - | - |
| Info | `i` |
| Auth | `a` |
| Resources | `r` |
| Subscriptions | `u` |
| Prompts | `m` |
| Skills | `k` |
| Tools | `t` |
| Tasks | `s` |
| Events | `e` |
| Protocol | `p` |
| Network | `n` |
| Console | `o` |